# Per-tool settings for `grep` and `read` in a Bedrock agent

The Anthropic Terraform provider, which is in public beta, manages Claude Managed Agents resources as code. Its `anthropic_beta_bedrock_agent` resource describes a Managed Agents `agent` on Amazon Bedrock. One kind of entry in the agent's `tools` list is `agent_toolset_20260401`, which has two optional parts. `default_config` applies to all tools in the set, and `configs` is a list of per-tool overrides.

The `grep` and `read` entries of `configs` have the same small shape. Each accepts two attributes, `enabled` and `permission_policy`, and both are optional.

**`enabled`** is a Boolean that decides whether the tool is enabled and available to Claude. A value set here overrides the `default_config` setting, so one tool can differ from the rest of its toolset. The `web_fetch` entry has an `enabled` attribute with the same meaning.

**`permission_policy`** governs approval. It controls whether calls to the tool are auto-approved or require confirmation. Three optional attributes nest inside it: `always_allow`, `always_ask` and `auto`. The `web_fetch` entry offers the same policy with the same three names.

For the `glob`, `grep` and `read` tools, the nested schemas of `always_allow`, `always_ask` and `auto` contain no fields. The attribute's name is the whole setting, and its value is an empty object:

```terraform
tools = [{
  agent_toolset_20260401 = {
    configs = [
      { grep = { enabled = false } },
      { read = { enabled = true, permission_policy = { always_ask = {} } } },
    ]
  }
}]
```

This fragment turns `grep` off whatever `default_config` says. It keeps `read` available and gives that tool the `always_ask` policy.